**Once AI has mapped a COBOL system, how do you tell which parts are safe to move?**

Anthropic describes a phase called risk analysis and opportunity mapping, in which AI uses the map of the codebase to assess which components are safe to move and which need careful handling. Modules with high coupling can be riskier to modernize. Isolated components are candidates for early, independent modernization. Where logic is duplicated, there is a refactoring opportunity. Areas with accumulated technical debt are documented at this stage, so that they don't turn up later as migration surprises.